**Saving an MCP tool's image as a viewable file**

A tool such as `render_chart` returns an image block, and the MCP Inspector CLI's default file format would store the whole result as pretty-printed JSON. To get a file that opens as a picture, the CLI can decode the bytes of a single image, audio or blob block, or write just the text of text blocks. The option is `--output-format raw`, used with `--output`, and it exists only for the methods `resources/read` and `tools/call`.

```bash
mcp-inspector --cli node build/index.js --method tools/call --tool-name render_chart \
  --output chart.png --output-format raw
```